**Matching a local file to a past state**

A technical writer named Sofia keeps a glossary file on her laptop and wants to know which point in her translation agent's note history holds exactly that text, without reading each entry.

Memory versions in Managed Agents memory stores on Amazon Bedrock (beta) carry a fingerprint. A version records one change to a memory, and List Memory Versions returns for each one `content_sha256`, the 64-character lowercase hex SHA-256 digest of the content, and `content_size_bytes`, its size in bytes. Sofia hashes her file and looks for the same digest.

```json
{
  "content_sha256": "ba7936d94c84d948a2232088f78228f175df6a8353b2d5bc9228eee5794a0024",
  "content_size_bytes": 28,
  "path": "/preferences/formatting.md"
}
```

Both fields are `null` when `operation` is `deleted` or the version is redacted. The `path` field gives the memory's path at the time of that write and is `null` when redacted.